An engineer at a logistics firm wants to run shipment-tracking agents on a server that her own team operates. She goes looking for a way to get started with the self-hosted version of Claude Managed Agents and wonders who can let her in.

Access to self-hosted Claude Managed Agents is requested by contacting the company's Anthropic account team, so that is her next step. There is one shortcut to check first. If she belongs to a Claude Console organization that already has access, she can sign in to the Claude Console at https://platform.claude.com and switch to that organization. If none of her organizations has access, she sends the request to the Anthropic account team.